**Q: Once I finish the questions for a new matter in commercial-legal, I'm automatically working inside that matter, aren't I?**

No. The `matter-workspace` skill in the commercial-legal plugin from Anthropic's claude-for-legal repository says not to auto-switch to a new matter. After the intake interview, it tells Claude to write `matter.md` from a template, seed `history.md` with a single "Opened" entry and create an empty `notes.md`, all inside `matters/<slug>/`, where the slug is the matter's short name. Claude is then to ask whether you want to switch to the new matter now, pointing to this command:

```
/commercial-legal:matter-workspace switch <slug>
```

Creating the matter and making it the active one are separate steps.